**Q: I've worked in funds for years and I believe PitchBook Premium in Claude has a cap table tool and one for LP commitments. Can you confirm?**

Yes, both appear on the PitchBook Premium listing in the Claude marketplace. They are `pitchbook_get_deal_cap_table`, named for a cap (capitalization) table, and `pitchbook_get_fund_lp_commitments`, where LP stands for limited partner. They belong to a group of six deal, investor and fund tools, two for each:

```
pitchbook_get_deal_participants
pitchbook_get_deal_cap_table
pitchbook_get_investor_funds
pitchbook_get_investor_investments
pitchbook_get_fund_lp_commitments
pitchbook_get_fund_portfolio_holdings
```

PitchBook describes the product as being for PitchBook clients, who can search and analyze firms, deals, funds and key players within their AI workflows.